Your application cannot browse an agent's working directory through an API in self-hosted Claude Managed Agents, because none serves it. On Kubernetes or Docker Compose, plan the transfer in advance. A project's code arrives when you attach its Git repository to the session, and finished changes leave when you have the agent run `git push` or upload them. For attaching files to the session and downloading what it produced, you can also use the Files API.